**Briefing: the Domain Driven Design plugin**

Domain Driven Design is a plugin listed in the Claude marketplace on claude.com. Its maker is Lex from SigmaStudioz, and the listing carries the label "Anthropic verified".

The listing describes the plugin as "Principal Driven Domain Design". That phrase differs from the plugin's title: the marketplace name is Domain Driven Design, while the description leads with "Principal" and reorders the words. The full description reads: "Principal Driven Domain Design: principal-level domain architecture, reusable engines, module gap tracing, and explicit agent handoffs."

After the colon, the description names four offerings:

1. Principal-level domain architecture.
2. Reusable engines.
3. Module gap tracing.
4. Explicit agent handoffs.

The first item repeats the word "principal" from the opening phrase and attaches it to domain architecture. The last item mentions agents and qualifies the handoffs as explicit. All four are claims made in the plugin's own marketplace description.

Two parties appear on the listing in different roles. Lex from SigmaStudioz is credited in the "Made by" line as the plugin's maker. Anthropic's name appears in the "Anthropic verified" mark. The plugin's page is at https://claude.com/marketplace/plugins/domain-driven-design.